**`NOCK_RECORD` and test locations in anthropic-sdk-typescript**

`NOCK_RECORD=true` is the setting that re-records the fixtures used by the tool-runner end-to-end tests in anthropics/anthropic-sdk-typescript, and it is the only case in which those tests reach the real API. Otherwise they replay decompressed `nock` fixtures from `tests/lib/tools/nockFixtures/`. Tests for the platform packages are kept elsewhere, in `packages/<name>-sdk/tests/`. Both arrangements are described in the repository's CLAUDE.md.